# Troubleshooting: `Native CLI binary for <platform>-<arch> not found` (TypeScript Agent SDK)

**Background.** The TypeScript Agent SDK normally carries its own native Claude Code binary in a platform package, an optional dependency such as `@anthropic-ai/claude-agent-sdk-darwin-arm64`. That is why most projects never install Claude Code separately. The SDK throws this error in two situations.

**Cause 1: optional dependencies were skipped.** If your package manager skips optional dependencies, the platform package is absent. Install `claude` separately and point the `pathToClaudeCodeExecutable` option at that binary:

```typescript
import { query } from "@anthropic-ai/claude-agent-sdk";

for await (const message of query({
  prompt: "Hello",
  options: { pathToClaudeCodeExecutable: "/path/to/claude" },
})) {
  console.log(message);
}
```

**Cause 2: the application was compiled with `bun build --compile`.** A single-file executable holds its files in a virtual filesystem named `$bunfs`, and `require.resolve` does not work there, so the SDK cannot resolve the bundled binary at runtime. The fix has three parts: embed the platform binary as a file asset, call `extractFromBunfs()` at startup to get a real path, and pass that path to `pathToClaudeCodeExecutable`.

**Checks when applying the second fix:**

- One compiled executable embeds the binary for one platform only. The platform package you import has to match your `--target`.
- If you are cross-compiling, install the non-matching platform package first, for example `npm install @anthropic-ai/claude-agent-sdk-linux-x64 --force`.
- For Windows, the binary's subpath is `claude.exe`, as in `@anthropic-ai/claude-agent-sdk-win32-x64/claude.exe`.